**List organizations in cURL**

List organizations in the Claude Compliance API takes a Compliance Access Key in the `x-api-key` header and a version in `anthropic-version`:

```bash
curl --fail-with-body -sS \
  "https://api.anthropic.com/v1/compliance/organizations" \
  -H "x-api-key: $ANTHROPIC_COMPLIANCE_ACCESS_KEY" \
  -H "anthropic-version: 2026-10-21"
```

The key needs the `read:compliance_org_data` scope. The response has three top-level fields. `data` is an array of organization records, each carrying `uuid`, `name`, `created_at`, and `organization_type`. `has_more` and `next_page` handle pagination.